**Questions and answers for new Claude Cowork users**

These answers reflect the opinions and advice of Austin Lau, growth marketing lead at Anthropic, in his article "Best practices for getting started with Claude Cowork" (June 3, 2026).

**What is Claude Cowork?**
It is a workspace in the Claude desktop app. A user points it at a folder, connects apps, describes an outcome and comes back to finished work.

**What should happen in the first 10 minutes?**
Lau lists five steps. The user opens the Claude desktop app and switches to the Claude Cowork tab, gives Claude something to work with, and tells Claude the desired outcome. The last two steps are to start with a real, well-known task and to make Claude ask questions before it starts.

**Is a better prompt the way to get a better result?**
Rarely, according to Lau. He holds that the gap between a mediocre Claude Cowork output and a great one almost never comes from the prompt, and that it depends on whether Claude has been given enough rich context to work with.

**What if no task comes to mind?**
Lau recommends putting the question to Claude itself. He notes that Claude has memory and is able to search past conversations. A user can therefore ask it two things: which tasks they do most often, and which ones to try in Claude Cowork.